The decision guide of the App Types reference, in the partner-built Zoom plugin for Claude, treats embedding Zoom products the same way in three cases: a General App plus the matching SDK embed. Zoom meetings take the Meeting SDK embed, Contact Center takes the Contact Center SDK embed, and Phone takes the Phone SDK embed. An embed is an SDK that puts Zoom functionality in the developer's app.